An export script for a school-bus routing product sometimes hangs for up to a minute while fetching the list of agent sessions, then dies with a `529` error. The developer's patch was to rerun the request immediately, with several copies in parallel.

On a self-hosted Claude Managed Agents server, list requests can time out under load: the server holds the request for up to 60 seconds and then returns `529`. The response's `retry-after-ms` header gives the time to wait, and the script should retry only after it has passed. Parallel copies work against the fix. The two ways to reduce the load are requesting smaller pages and sending fewer requests at once, so the script should drop the duplicates and shrink its page size.